A food-delivery startup keeps its intended Claude usage ceilings in a config file. A drift checker compares that file with the live values for the company and for each workspace, corrects a workspace that differs, then verifies the reply. After an upgrade, the checker can no longer match any entry to its config line.

It matches entries on `group_type`, which the Claude Admin API stopped returning in Claude API version `2026-10-21`. The replacement is `group.type`. The change reached three places, and this tool touches all of them: organization rate-limit entries, workspace rate-limit entries, and the response to setting a workspace's rate limits.

Under `anthropic-version: 2026-10-21`, the Python lookup changes like this:

```python
kind = entry["group"]["type"]  # replaces entry["group_type"]
```

The verification step that follows a correction needs to read `group.type` too.